Birdwatchers chat with a field-guide service written in Go, and each species lookup returns pages of text that stay in the conversation. The developer wants that text cached but finds nothing that exposes the wrapper around the function's output.

That wrapper is the `tool_result` block, and the Go SDK's tool runner (beta) exposes no hook for modifying it. Prompt caching is still within reach: set `cache_control` on the inner content blocks that the handler returns.

```go
func(ctx context.Context, input SearchDocumentsInput) (anthropic.BetaToolResultBlockParamContentUnion, error) {
	return anthropic.BetaToolResultBlockParamContentUnion{
		OfText: &anthropic.BetaTextBlockParam{
			Text:         lookupSpecies(input.Query),
			CacheControl: anthropic.NewBetaCacheControlEphemeralParam(),
		},
	}, nil
}
```

`lookupSpecies` and `SearchDocumentsInput` belong to the application. The handler is passed to `toolrunner.NewBetaToolFromJSONSchema` along with the tool's name and description. The outer block's `cache_control` is not currently settable through the Go runner.